"Too big" is the only label that a genealogy app gives to oversized uploads, whether the user sent scanned letters or a very long family history as text. Support staff cannot tell what to advise.

The Claude API separates these failures into two errors. HTTP 413 `request_too_large` is returned when the request body exceeds the maximum size or when image data is too large. Input that goes over the model's context window is a different error: HTTP 400 `invalid_request_error`, with the message `prompt is too long`.

A handler that watches only for 413 misses the second case. The app should test for both, and for the 400 it should read the message, because that status also covers malformed JSON and missing parameters. Neither error is retryable as sent. For a 413, the remedies are truncating history, compressing or resizing images, or splitting large documents into chunks.